`mcp_server_url`, `aud_tenant` and `scope`, the fields of a `wag` credential for workload authorization grants (a by-request Claude Managed Agents beta on the Claude API), are spelled differently in some SDK languages:

- `mcp_server_url`: `mcpServerUrl` in Java, `mcpServerURL` in PHP, `McpServerUrl` in C#, `MCPServerURL` in Go.
- `aud_tenant`: `audTenant` in Java and PHP, `AudTenant` in C# and Go.
- `scope`: `Scope` in C# and Go.

The fields give the MCP server's URL, your account identifier on its authorization server, and the OAuth scopes to request.